**Q: I assumed the Endor Labs plugin for Claude Code only reports security problems, and that I'd have to go somewhere else to deal with them. Is that right?**

That is narrower than what the plugin claims. According to its listing in the Claude plugin marketplace, Endor Labs AI Plugins (also called the Endor Labs Agent Kit) brings application security scanning directly into the development workflow, and it names three activities: scanning, prioritizing, and fixing security risks. The scope it describes is the software supply chain. The listing says developers can do all three without leaving their coding environment, so ranking and fixing the findings are part of the stated purpose alongside the scan itself.